T. Rowe Price is an active manager, which means its investment decisions rest on fundamental research that the firm does itself. In that research, analysts and portfolio managers read and evaluate large volumes of information and then apply their judgment to reach a view. The firm's goal in using Claude, as set out in its September 10, 2026 announcement with Anthropic, is to give those people more capacity for this type of work.